**A full subagent list doesn't use up the workflow allowance**

A lead agent already lists 20 distinct subagents, and its developer wants to name more agents for workflows. That works in the Claude Managed Agents beta, since the maximum of 20 unique agents applies to each list on its own. If the goal is more parallel work of one kind, no extra entry is required: the lead may call several copies of a listed subagent within the session's thread limit. The lists in question are `predefined_agents` under `subagents` and under `workflows`. Amazon Bedrock doesn't provide the `multiagent_20261001` type they depend on.